Priya spent a week auditing her team's tools with VoiceOver running. The audit is over, but Claude Code still prints flat, labeled lines, and she wants the visual interface back.

She is seeing screen reader mode, and turning it off means reversing whichever method turned it on. The first startup line names that method.

- For `on via flag`, she starts Claude Code without `--ax-screen-reader`.
- For `on via env`, she unsets the `CLAUDE_AX_SCREEN_READER` environment variable, and removes it from her shell profile if she added it there.
- For `on via settings`, she sets `axScreenReader` to `false` in her user settings file.

If she would rather leave the setting at `true` and switch the mode off in one shell, the variable can override it. A value of `0` keeps the mode off even when `axScreenReader` is `true`:

```bash
export CLAUDE_AX_SCREEN_READER=0
```